Having run her eval before and after removing a subagent, a developer at a language-learning app wanted the two runs lined up, plus a sense of what the next run would consume.

Anthropic's single-agent-loop skill (single-agent-loop-kit) includes two scripts for this:

```text
scripts/compare.py <flow dir> <before> <after>
scripts/estimate.py <flow dir> <measured variant> --reps N
```

`compare.py` puts two eval runs side by side on task completion, latency, model calls, tokens and cost. It lists the tasks whose writes or routes changed and says whether the change holds. `estimate.py` estimates the tokens the next run will use from one already measured, and adding `--actual <variant>` shows the estimate next to what a finished run used.

The flow dir holds one subfolder per variant. It is `.claude/hillclimb/<name>/` unless the team keeps results somewhere else.